**An empty `structuredPatch` from the `Write` tool (TypeScript Agent SDK)**

`structuredPatch` is the array of diff hunks in `FileWriteOutput`, the result of the `Write` tool in the TypeScript Agent SDK. An empty array has four possible causes:

1. The file was newly created.
2. The write changed nothing.
3. The diff timed out.
4. The overwritten content was larger than about 10 MB, so Claude Code skipped the diff.

Only the first case involves a new file, so an empty `structuredPatch` is not proof of creation.